**Using beta features in a Ruby Message Batch**

*I want a beta feature enabled for a Claude API Message Batch in Ruby. My guess was to put `betas:` inside each request's `params`. Is that where it goes?*

It goes at the top level of the call, beside `requests:`. You also need the beta namespace: in the Claude API Ruby SDK, use `client.beta.messages.batches` in place of `client.messages.batches` when a batch needs beta features.

```ruby
batch = client.beta.messages.batches.create(
  betas: betas, # the betas you want to enable
  requests: [{
    custom_id: "request-1",
    params: {
      model: :"claude-opus-5-6",
      max_tokens: 16000,
      messages: [{ role: "user", content: "Summarize climate change impacts" }]
    }
  }]
)
```

`betas:` and `requests:` are sibling keyword arguments, and each request keeps its `custom_id` and `params`.